Before implementing a call to the Zoom Users API, a developer should look up the exact scopes on that operation's page in Zoom API Hub. The reason is that scope names are set operation by operation, and granular scope names are frequent. This advice is one of the notes in `skills/rest-api/references/users.md`, the Users API reference that comes with the Zoom plugin for Claude in the anthropics/knowledge-work-plugins repository on GitHub.